Endpoints, parameters and behavior that an integration relies on today can change while Claude Platform OAuth remains in beta. The software is prerelease, and production use might not be a suitable fit for it. Anthropic provides it under the Service Specific Terms together with the developer's agreement, for example the Commercial Terms of Service. The label for this status is Beta Service.